**Q: Why is Thomson Reuters' quality bar for AI so high, and did Anthropic help them reach it?**

The bar follows from the cost of a mistake. In Anthropic's case study on Thomson Reuters and Claude, CTO Joel Hron explained, "The risk of providing wrong advice is substantial, so our quality thresholds are extraordinarily high." On the second part of the question, Hron called the partnership with Anthropic "exceptional" and said that Anthropic's guidance and support had helped Thomson Reuters' engineering teams maximize the models. The case study reports that Claude consistently met the company's rigorous standards.